**Comparison: the two largest tool groups on Cotality's MCP server**

Cotality's MCP server, which gives Claude users access to Cotality's property data, lists 21 tools whose names fall under six prefixes: `at-`, `clip-`, `hazard-`, `pd-`, `pr-` and `pv-`. The two biggest groups are `hazard-` and `pr-`, and their names point to different subjects.

**The `hazard-` group has nine tools.** Seven of them are each named for one kind of risk:

- `hazard-get_crime_risk`
- `hazard-get_earthquake_risk`
- `hazard-get_fire_risk`
- `hazard-get_flood_risk`
- `hazard-get_hail_risk`
- `hazard-get_lightning_risk`
- `hazard-get_wind_risk`

The other two, `hazard-get_building_data` and `hazard-get_geocode`, share the prefix without naming a risk.

**The `pr-` group has five tools.** Two are named for a home price index and three for trends:

- `pr-get_home_price_index`
- `pr-get_home_price_index_forecast`
- `pr-get_listing_trends`
- `pr-get_market_trends`
- `pr-get_rental_trends`

**Where they differ.** Names in the `hazard-` group mostly identify a danger, while names in the `pr-` group identify prices or market movement. The word "forecast" appears in a single name among all 21 tools, `pr-get_home_price_index_forecast`.

**What they share.** Both groups belong to a server that, in Cotality's description, supplies property data and analytics across real estate, mortgage, insurance, lending, appraisal and further workflows. Cotality adds that the available intelligence continues to expand.